How current an answer about nonprofits is depends on which part of Candid's data Claude draws from. News and knowledge base material receive continuous updates. Records about organizations get regular updates, and they have three origins: IRS filings, official registrations, and direct input. Both kinds of content reach Claude through the Candid connector, a beta integration offered on paid Claude plans.